**How to start a cloud account link from the correct Anthropic organization**

These steps begin linking an AWS account, Google Cloud project or Azure subscription in Anthropic's Verification Portal.

1. **Open the portal.** Sign in at portal.anthropic.com. If your Claude Console sign-in goes through AWS or Google Cloud, go to the Console's Grants or Programs page instead and click **Open Verification Portal**. If your company has no Anthropic organization, create a free account in the portal and pick **Company or organization**.

2. **Decide which organization should hold the link.** Your reason for linking determines it:
   - Linking for a program: use the organization that has the program or is applying for it.
   - Linking to send user profile IDs: use the organization that creates your user profiles.
   - Linking for both reasons, where these are two different organizations: ask your Anthropic account team.

3. **Confirm the active organization.** Its name is at the bottom of the sidebar, and clicking the name lets you select another. The account is linked from whichever organization you're signed in to, and you can't move it to a different one yourself afterward.

4. **Identify the account.** At portal.anthropic.com/linked-accounts, click **Link account**, select your cloud and enter its ID:
   - AWS takes the 12-digit account ID, followed by an answer to **Which kind of AWS account is this?**
   - Google Cloud takes the project ID. The project number is the wrong value for this field.
   - Microsoft Azure takes the subscription ID together with the directory (tenant) ID.

5. **Click Next.** The portal displays the setup to run in that account.